**How a device knows where a pushed folder starts and ends**

When a user drops a folder on the Hardware Buddy window of the Claude desktop app, the receiving Bluetooth LE device gets one message marking the start of the transfer and another marking its end. The opening message includes a name and a total, and the files follow one at a time through repeated file/chunk/file_end sequences. In the Hardware Buddy BLE protocol these bracketing commands are `char_begin` and `char_end`, and the device acks both:

```
desktop:  {"cmd":"char_begin","name":"bufo","total":184320}
device:   {"ack":"char_begin","ok":true}

desktop:  {"cmd":"char_end"}
device:   {"ack":"char_end","ok":true}
```